Developers who want a lasting history of the event notifications that Zoom sends to their endpoint have to keep that data themselves. The instruction is three words long, "Store your own", and it stands in place of any retention period. It is the entry for webhook events in the minutes-calculation guide of the partner-built Zoom plugin for Claude, hosted in the GitHub repository anthropics/knowledge-work-plugins.